**Side effects of a narrowly aimed instruction**

A generic "say what you can and can't do" template caused 10 tau2-bench retail cases to fail after one prompt change, outweighing the 3 cases that the change had been written to fix and did fix. The pass rate for Claude Sonnet 5 at `low` effort landed at 71.9%. The change, an instruction to hand off to a human only on request, was step 4 of Anthropic's first September 2026 search, and the Claude API skill's `hillclimb` command rolled it back.